**Got a 403 from Claude Tag's Get Bundle Plugins. Where's the actual reason in the response?**

Look at `error.details.error_code` in the response body. For Get Bundle Plugins, the beta Claude API method at `GET /v1/organizations/claude_tag/bundles/{bundle_id}/plugins`, that field holds the specific code, for example `api_key_scope_missing`. The value is nested: inside the body's `error`, go to `details`, then to `error_code`.

Reading it matters because the endpoint's specific codes share status 403. The other three values you may find there are `claude_tag_writes_not_enabled`, `compliance_configuration_restricted` and `organization_level_scoped_api_key_required`. General HTTP errors are also possible on this method.